Internal productivity is not the limit of what one Claude Enterprise customer has in view. Its leadership team has been "really impressed with what Claude and Anthropic can do," and the company sees "a lot of potential," in the words of its Chief AI Officer, Bethany Miles. Anthropic's case study records these remarks in its look ahead for that customer, Advantage Solutions.